SEP-2567, a Model Context Protocol (MCP) proposal created on 2026-03-11, lists five categories of things that attached in practice to a session's lifetime: negotiated capabilities and protocol version, elicitation and sampling intermediate state, application state, mutable list endpoints, and resource subscriptions. Its own scope covers just two of the five, namely application state and mutable list endpoints. The remaining three it treats as handled by other SEPs.